**Our users often leave a Claude conversation for a whole afternoon and come back. Long pauses mean we want the 1-hour prompt cache, right?**

Not when the pauses are that long. A gap of more than an hour expires both the 5-minute cache and the 1-hour cache, so the returning request misses either way. The cached prefix (the repeated start of the request) then gets written again, and the 1-hour setting does that at 2x the input price, while the default does it at 1.25x.

To check, look only at your pauses longer than 5 minutes. If about 60% or more of them also run past an hour, use the 5-minute default. That rule applies on any Claude model.